**Is there an API call that shows me all the invitations my organization has sent out? I'd rather not click around looking for them.**

Yes. The List Invites endpoint of the Claude API, part of the beta organization API, does this. Send a `GET` request to `/v1/organizations/invites` and it lists the organization's invites.

```bash
curl https://api.anthropic.com/v1/organizations/invites \
    -H 'anthropic-version: 2026-10-21' \
    -H "Authorization: Bearer $ANTHROPIC_API_KEY"
```

The invites come back in the response's `data` array, 20 per page by default. With no status filter, the list includes pending, accepted and expired invites, so you see more than the outstanding ones.